# Receiving Raw Video in the Zoom Video SDK for Linux

The Zoom Video SDK for Linux is a C++ library that can hand an application the raw video frames of a session participant. The Linux guide in the video-sdk skill of the Zoom plugin (`partner-built/zoom-plugin` in the `anthropics/knowledge-work-plugins` repository) describes the mechanism. An application subclasses `IZoomVideoSDKRawDataPipeDelegate`, the interface that receives raw data callbacks, and subscribes an instance to a user's video pipe.

The guide lists three methods for such a subclass:

```cpp
class VideoDelegate : public IZoomVideoSDKRawDataPipeDelegate {
    virtual void onRawDataFrameReceived(YUVRawDataI420* data) override { /* handle */ }
    virtual void onRawDataStatusChanged(RawDataStatus status) override { /* handle */ }
    virtual void onShareCursorDataReceived(ZoomVideoSDKShareCursorData info) override {} // REQUIRED in 2.4.12
};
```

SDK 2.4.12 requires `onShareCursorDataReceived`, although an empty body is enough. The guide cautions that interface methods may be added or removed from one SDK version to another.

Subscription names a resolution and a delegate instance. With a delegate subclass called `VideoEncoder`, it reads:

```cpp
user->GetVideoPipe()->subscribe(ZoomVideoSDKResolution_720P, new VideoEncoder());
```

Frames then arrive in YUV I420 format through `onRawDataFrameReceived`, while `onRawDataStatusChanged` reports either `RawData_On` or `RawData_Off`.

Each frame is a `YUVRawDataI420` object. `GetStreamWidth()` and `GetStreamHeight()` give its dimensions, and `GetYBuffer()`, `GetUBuffer()` and `GetVBuffer()` return its three planes. An optional alpha plane comes from `GetAlphaBuffer()`. The frame also exposes `GetTimeStamp()`, `IsLimitedI420()` and `GetRotation()`, whose value is 0, 90, 180 or 270.

Asynchronous processing relies on reference counting. The code first asks whether a reference can be added, takes one, works on the frame in a background thread, and releases it afterward:

```cpp
if (data->CanAddRef()) {
    data->AddRef();
    // Process in background thread
    data->Release();
}
```